A project that used to live at another path can still have Claude Code sessions tied to the old folder after a purge. A similarly named folder might also be an unrelated project, so confirm which case applies before deleting more. When the folder really is the project's previous path, run `claude purge <path>` with that folder as the path, and otherwise do not run it. Claude Code flags this situation in the output of `claude purge` with the words `Sessions stay for a folder with a similar name`.